**Resumption tokens are not guaranteed on message threads**

The resumption token is the value that an application sends back to continue a paused turn under Resumable Messages, a Claude API beta (header `resumption-2026-10-08`). On a message thread, a response might not get one. Code that resumes turns on threads therefore needs a branch for a response that has no token, in addition to the usual path that sends a continue request with the token.